# Annotated specimen: the text a Workflow call returns

In Anthropic's Python orchestration-mode example for the Claude API, the orchestrating model calls a `Workflow` tool with a list of subtasks, and `run_workflow(model, raw_subtasks)` returns one string. Suppose you set `MAX_TOTAL_SUBTASKS` to 2 for a trial and the model asks for three audits. The result has this layout:

```text
(note: 1 subtasks beyond MAX_TOTAL_SUBTASKS=2 were not run; rerun them in a follow-up Workflow call)

[agent 1: audit the retry logic]
<findings of subagent 1>

[verify 1]
<verdict on result 1>

[agent 2: audit the config loader]
(subagent failed: <type>: <error>)

[verify 2]
<verdict on result 2>
```

**The opening note** appears only when the list was cut. `MAX_TOTAL_SUBTASKS` limits how many subtasks one Workflow call may queue. A different constant, `MAX_CONCURRENT` (10 in the example), is the `max_workers` of the `ThreadPoolExecutor` and governs only how many subagents run simultaneously, so it never removes work.

**The `[agent N: task]` blocks** are first-wave results, numbered from 1.

**The `[verify N]` blocks** come from a second wave that starts after the first finishes. `verify_prompt_for(task, result)` builds one prompt per result, and those prompts use the same thread pool and the same `run_one` function, which checks a journal of recorded results before launching a subagent. Refuted results are not filtered out; each verdict sits directly under its result.

**The failure line** is an exception caught in `run_one` and turned into text. Despite it and the overflow note, this call returns `is_error` false. The flag is true only for "Workflow error: no usable subtasks were provided."